**Q: I'm paging through a Claude project's collaborators with the Compliance API. Can I decode the page token and compute offsets so I can jump ahead?**

No. The token is opaque: treat it as a plain string and do not parse or interpret it, because its format may change without notice. To paginate List project collaborators, take `next_page` (a string or null) from the current response and send it unchanged as the `page` query parameter of the next request. The boolean `has_more` tells you whether more records exist beyond the current results.

```bash
curl -G https://api.anthropic.com/v1/compliance/apps/projects/$PROJECT_ID/collaborators \
    --data-urlencode "page=$NEXT_PAGE" \
    -H 'anthropic-version: 2026-10-21' \
    -H "Authorization: Bearer $ANTHROPIC_COMPLIANCE_API_KEY"
```

Here `$NEXT_PAGE` holds the previous response's `next_page` value.